**I've always kept long chats under control by dropping old turns and shrinking old tool output. I assumed the model doesn't care. Still fine on Claude Haiku 5.5?**

That assumption no longer holds on Claude Haiku 5.5 or other models with preserved thinking. The Claude API checks every replayed thinking block against the messages that preceded it, so client code that shortens, summarizes, reorders or rewrites already-sent messages can cost you the reasoning after the edit or fail the request.

Audit sliding windows, keep-last-N logic, client-side summaries, "micro-compaction" of old tool results, media caps, and context-length recovery that runs after an error. If you summarize, note whether any turns get replayed verbatim after the summary, because that determines which fix you need. The API's own threshold compaction and context editing never count as edits.